The check built into CMEK (customer-managed encryption keys) attachment on Claude Platform on AWS consists of a single encrypt call and a single decrypt call against your AWS KMS key. A mistake in the key policy therefore becomes visible at the moment you attach the key to a workspace, and it can take the form of a KMS access error. Later, once the key has taken effect, CloudTrail logs the calls made to it.